**Customizing the Claude Code interface itself**

*Q: This might be a silly question, but I'd love a little side panel next to my conversation in Claude Code. Can you actually change how the thing looks, and what would I need to know to build that?*

A: You can, with a mod. A mod is a kind of plugin (an installable unit for Claude Code) that changes how Claude Code looks and behaves, and adding a pane beside the conversation is one example of what a mod can do. Mods are made of event handlers written in JavaScript or TypeScript, so knowing either language is the skill you need to build your side panel.